Picture Claude running a BigQuery job in a project outside your perimeter while the dataset it reads lives inside. A single request from a Google Cloud identity connection in Claude Tag then spans both sides, and permitting it means the calling identity can carry data out to the outside project, as far as its IAM roles reach. Keep the permission to that one identity, that API, and that project. The mechanism is an egress rule on the VPC Service Controls perimeter.